**Handover memo: the workspace policy you now own**

You are taking over the Claude Console settings for Enterprise Frontier Safeguards (EFS), which is in beta on Claude Platform. One setting works at the level of the whole organization: **Policy for new workspaces**. Using it is optional. Its purpose is to make workspaces start out with EFS controls when someone creates them.

**Where it lives.** Open the Data retention page (https://platform.claude.com/data-controls/retention), choose **Organization** at the top, and look for **Policy for new workspaces**. The same place serves for setting it the first time and for editing it later.

**What you can put in it.**

- A rule on Anthropic Human Review. Under **Who reviews flagged cases?**, you can require it on or require it off.
- A requirement for customer-owned storage, meaning a bucket of ours, or the name of one particular bucket.
- A requirement for a customer-managed key, meaning a key from our own key management service, or the name of one particular key.

**The order that matters.** Add the bucket or register the key first, and require it second. If you reverse those steps, nobody can create a workspace that keeps Sealed Safety Data, which is the encrypted record of prompts, responses, and model reasoning.

**What it won't do for you.** Workspaces that exist today keep their settings when you save a policy. To bring one of them onto EFS, switch to that workspace on the Data retention page and turn on EFS there. The Default Workspace can't use EFS.

**How it's enforced.** Anthropic refuses a request to create a workspace, or to change one, when the request breaks the policy.